# How to add a rule to `anthropic-java-detekt-rules`

The `anthropic-java-detekt-rules` module in the anthropics/anthropic-sdk-java repository holds the custom detekt lint rules for the Anthropic SDK for Java. A new rule touches five files, followed by one script.

1. **Write the rule class.** It goes in `src/main/kotlin/com/anthropic/detekt/YourRule.kt`, where `YourRule` stands for the name of your rule.
2. **Register it.** Add the rule to `AnthropicRuleSetProvider.kt`, keeping the registrations in alphabetical order.
3. **Give it a default.** Put an entry for the rule in `src/main/resources/config/config.yml` with `active: true`. This list is alphabetical as well.
4. **Enable it.** In `config/detekt/detekt.yml`, turn the rule on under the `anthropic:` key and add any `excludes` that it needs.
5. **Test it.** Write a test in `AnthropicRulesTest.kt`. If the rule carries the `@RequiresTypeResolution` annotation, use `compileAndLintWithContext(env, ...)` in the test.

Once all five are done, regenerate the baseline, which is the set of files at `config/detekt/baseline-*.xml` that holds pre-existing violations:

```bash
./scripts/detekt-baseline
```

Commit the updated baseline files. Note that steps 3 and 4 edit two different YAML files: `config.yml` receives the default entry, while `detekt.yml` is where the rule is enabled and where its `excludes` are set.